**Cashfree on the Claude marketplace**

Cashfree is a connector listed on the Claude marketplace at claude.com/marketplace/plugins/cashfree. Its listing carries the tagline "Your All in One AI Assistant" and an "Add to Claude" button. The connector links Claude with Cashfree, and the listing describes its purpose as letting users manage their entire payments ecosystem through natural conversation with Claude.